The `xhigh` level is a value of the effort parameter that Anthropic added on Claude Opus 4.7 on April 16, 2026. It sits between `high` and `max`. The level is tuned for long-running agentic and coding tasks, meaning over 30 minutes, with token budgets in the millions. No beta header is required.